**Disk-full wording before Claude Code v2.1.309**

Before v2.1.309, Claude Code phrased its disk-full messages as follows, with `<dir>` standing for its temp directory:

```text
Your disk quota is full on the filesystem with Claude Code's temp directory <dir> (EDQUOT)
The filesystem with Claude Code's temp directory <dir>, or your disk quota on it, is full (ENOSPC)
Command output was lost: the temp filesystem at <dir> is full
```

The last one could also end `... is out of inodes`. Recovery is unchanged: free space, quota, or inodes on that volume, or restart with `CLAUDE_CODE_TMPDIR` pointing to a volume with room, then rerun the command.